A bakery owner knows exactly which figures he cares about. His trouble is that every Monday he has to go hunting for them, and when he finds them he cannot tell whether a dip matters.

The report-pack skill in Anthropic's Small Business plugin starts from that situation. Its stated premise is that owners already have the report they want in their head, and what they lack is having it show up on Monday without chasing it.

It solves this by chaining two other skills from the same plugin. First, `report-builder` produces the pack itself, meaning the owner's chosen set of recurring numbers. Then `business-pulse` wraps that pack in a snapshot of the business, so the baker's figures arrive with enough context for him to act on them.